`row.group.tags`, `row.group.claude_project_id` and `row.cost.amount` are the Python SDK attributes to read from a Usage and Cost Analytics API cost report grouped by claude.ai project and project tag (beta, Claude Enterprise only). The tag value sits under `claude_project` and then under the tag key, here `cost_code`.

```python
import anthropic

client = anthropic.Anthropic()
rows = client.beta.organization.analytics.cost.list(
    starting_at="2026-11-01T00:00:00Z",
    ending_at="2026-12-01T00:00:00Z",
    group_by=["claude_project_id", "tags.claude_project[cost_code]"],
    limit=1000,
)

for row in rows:
    tags = row.group.tags or {}
    cost_code = tags.get("claude_project", {}).get("cost_code")
    print(f"{row.group.claude_project_id}, {cost_code}: {row.cost.amount}")
```

Each printed amount is a decimal string in cents.